To have Claude apply your own standards to future design specs in Claude Cowork, you have two routes: turn the work of the current task into a new skill, or adjust an existing plugin skill to reflect your practices. Either takes a few minutes of conversation, started with a request like "Make what we've done in this task so far into a skill, or edit the /design-handoff skill with my feedback." The /design-handoff skill named there comes from the Design plugin.